Which events mean "stop reading"? The developer of a kayak-rental weather briefer guessed, and broke out of his loop on any error or idle signal. Both guesses can cut a briefing short. For a self-hosted Claude Managed Agents session, the Python stream loop should treat three events this way:

```python
for event in stream:
    match event.type:
        case "session.error":
            error_message = event.error.message if event.error else "unknown"
            print(f"\n[Error: {error_message}]")
        case "session.status_idle":
            if event.stop_reason.type != "requires_action":
                break
        case "session.status_terminated":
            break
```

`session.status_terminated` always finishes the loop. `session.status_idle` finishes it too, except when `stop_reason.type` is `requires_action`, which signals a pause for a tool call. `session.error` is reported and reading continues, since the server may retry a failed model call and still complete the turn.